**Which files count as eval artifacts**

Artifacts, in an eval of a Claude-powered app, include input PDFs and images, generated HTML, SVG or plots, and files the model wrote. Whenever cases carry any of these, the reviewer must be able to see them before being asked to sign off on the grading method. The order matters because approval requires having read the raw material that was graded. In the build-eval `report.html`, the full viewer shows artifacts through `attachments` slots; the lite report needs their paths in the handover message.